**Answering billing questions in a recipe-planning app**

A developer runs a recipe-planning web app that uses Linked billing in Claude Platform OAuth. Customers write in about an approval screen, a spending limit, and an email they received, and the support team has been guessing at what each message refers to.

With Linked billing, an app's customers see three things: an approval page, spend caps, and emails. Anthropic documents them so that developers can support their customers. The guide is titled "What your customers see":

https://platform.claude.com/docs/en/manage-claude/oauth-apps/linked-billing/what-your-customers-see

The developer can give the support team this guide and sort each ticket by whether it concerns the approval page, a spend cap, or an email.

Claude Platform OAuth is a Beta Service, meaning prerelease software. Its endpoints, parameters, and behavior can change during the beta, and it might not be suitable for production use.